**Say a few stragglers in my Claude batch never finish. Am I locked out of all the results indefinitely?**

You aren't. With the Message Batches API, results open up when all messages in the batch have completed or when 24 hours have passed, whichever happens first. Slow requests can therefore delay access by 24 hours at most. Most batches complete within 1 hour. Processing might be slowed by current demand and by the volume of requests that you send, though, and in that case you might see more requests expiring after 24 hours. Write your result handling so that it expects some expired requests.